**Does a policy helper's output get merged with our MDM profile, or does it replace it?**

It largely replaces it. Once a Claude Code `policyHelper` emits `managedSettings`, that object is the managed settings source for the run. Claude Code reads the cross-source keys from it, doesn't merge parent settings from an embedding host, and ignores the MDM, file, and HKCU sources.

Some keys are exceptions, including these:

* `forceRemoteSettingsRefresh`: its startup check happens before the helper runs and reads any admin source.
* `enforceAnthropicSignIn`: read from the MDM policy or managed settings file.
* `inferenceIdpOidc`: read, together with its gateway address, from the MDM policy or managed settings file that names the helper.

Set those keys in the sources listed, and have the helper emit the rest of your policy.